**Sending Claude Office add-in traces to your own collector**

Organizations that run an OpenTelemetry collector can receive the Claude Office add-in's traces there. The collector has to accept OTLP/HTTP, since the add-in lives in a browser WebView and so has no gRPC support. Only the base HTTPS URL is supplied, as the add-in adds the `/v1/traces` path itself before posting. Without this configuration, the add-in has no custom collector. The base URL goes in the manifest key `otlp_endpoint`.